More than 210 tests came out of a prompt that requested "~50 tests". The result suggested that a number in a prompt only loosely constrains an agent, and that holding it to a strict test count may require enforcement in harness code instead. The agent in question belongs to the riv2025-long-horizon-coding-agent-demo, an archived AWS re:Invent 2025 project; its CLAUDE.md records the finding and lists `us.anthropic.claude-opus-4-6-v1` as the model in its 2026-02-26 configuration.